# Questions on failing deliveries to a Claude API telemetry destination

A telemetry destination is an OTLP/HTTP endpoint that receives an organization's OpenTelemetry spans from the Claude API.

**`last_error` still shows `timeout`, yet spans are arriving. Is something wrong?**
Not necessarily. In `delivery_health.traces`, a successful delivery doesn't erase `last_error` or `last_error_at`, and the two fields only ever change as a pair. When `last_success_at` is the later timestamp, at least one delivery has gone through since the recorded failure.

**Will the API keep trying a broken endpoint indefinitely?**
No. Once deliveries have failed for longer than a threshold, without a single success in between, the API disables the destination with the reason `sustained_failure`.

**How long is that threshold?**
Anthropic configures it, and it isn't part of the API contract. Monitoring shouldn't depend on a particular duration.

**Why does a long outage show `invalid_address` and not `sustained_failure`?**
The most recent failed delivery decides the label. If it failed with an invalid address, such as a hostname that doesn't exist or an address that isn't publicly routable, the reason is `invalid_address`. The threshold is the same in both cases.

**How can one tell whether a caller or the API disabled the destination?**
A disabled destination carries `state.reason`. The type `caller` means that an update set `state` to `disabled`. The types `sustained_failure`, `invalid_address` and `redirect` mean that the API disabled it and say why.

**Can a caller choose the reason?**
No. `state.reason` is read-only.